A .zip file is the form a Claude skill should be in when it is uploaded, and several tests belong to the same stage. The skill should trigger on obvious tasks and on requests that have been paraphrased, while unrelated topics should not set it off. Its functional tests need to pass, and tool integration, where there is any, needs to work. Anthropic groups these checks under "Before upload" in its Complete Guide to Building Skills for Claude.